**`NODE_VERSION` and `use_node_cache`**

`NODE_VERSION` is the environment variable that selects the Node.js version for the Claude Code Base Action, with values such as '18.x', '20.x' or '22.x' and a default of '18.x'. It belongs in the step's `env` block rather than under `with`. `use_node_cache` is a separate input, `'false'` by default, that enables Node.js dependency caching for projects with lock files.

```yaml
- name: Run Claude Code with Node.js 20
  uses: anthropics/claude-code-base-action@beta
  env:
    NODE_VERSION: "20.x"
  with:
    prompt: "Your prompt here"
    anthropic_api_key: ${{ secrets.ANTHROPIC_API_KEY }}
```